A provisioning pipeline for a food-truck scheduling service was granted `aws-external-anthropic:Create*`, on the theory that it only ever adds things. Three of its steps still fail: adding a key, publishing a new skill revision, and attaching a workspace to a telemetry export.

Those steps call routes on Claude Platform on AWS whose IAM actions do not begin with `Create`. `POST /v1/organizations/external_keys` needs `RegisterKey`. `POST /v1/skills/{id}/versions` needs `UpdateSkill`. `POST /v1/organizations/telemetry_destinations/{id}/workspaces/{workspace_id}` needs `AddTelemetryDestinationWorkspace`. Listing those three action names in the pipeline's policy covers the gap.

The third has a condition. `AddTelemetryDestinationWorkspace` applies to the workspace in the route, and only on a destination whose **Workspaces** option is **Selected**. A destination configured with an **All except** list is changed through `UpdateAccountTelemetryDestination` instead.